When Claude Code answers `/plugin isn't available in this environment`, install the plugin from the surface you are actually using. In the VS Code extension, follow that extension's own steps for installing a plugin. If you have a terminal, there are two routes: run `claude` and type `/plugin` in the session, or skip the session and install from the shell:

```shell
claude plugin install <plugin>@<marketplace>
```

Here `<marketplace>` is the catalog that the plugin comes from.